# Handover Memo: Setup Job and Request Handler for Our Managed Agent

You are taking over a Go service built on Claude Managed Agents (beta). It reaches an MCP (Model Context Protocol) server, and the code is split along the two calls that such a connection needs.

**The setup job** runs `client.Beta.Agents.New` once, since agents are persistent and creation stays out of the request path. That call declares the MCP server and its toolset without any authentication. Our `Tools` slice, of union type `anthropic.BetaAgentNewParamsToolUnion`, has two elements, so the agent gets the agent toolset and the server's tools side by side:

```go
Tools: []anthropic.BetaAgentNewParamsToolUnion{
    {OfAgentToolset20260401: &anthropic.BetaManagedAgentsAgentToolset20260401Params{
        DefaultConfig: defaults,
        Configs: []anthropic.BetaManagedAgentsAgentToolConfigParamsUnion{
            {OfWebFetch: &anthropic.BetaManagedAgentsWebFetchToolConfigParams{Enabled: anthropic.Bool(false)}},
        },
    }},
    {OfMCPToolset: &anthropic.BetaManagedAgentsMCPToolsetParams{MCPServerName: "github"}},
},
```

The variable `defaults` is an `anthropic.BetaManagedAgentsAgentToolsetDefaultConfigParams` holding toolset defaults such as `PermissionPolicy`. Anything about a single tool goes into `Configs`, and our one entry there turns web fetch off.

**The request handler** runs `client.Beta.Sessions.New` with the stored agent ID. Credentials enter at this point, through vaults, which are stores holding credentials for the server's URL. We fill four fields of `anthropic.BetaSessionNewParams`:

| Field | What we pass |
|---|---|
| `Agent` | the agent to run |
| `EnvironmentID` | `environment.ID` |
| `VaultIDs` | the vaults with the MCP credentials |
| `AsyncTools` | the async tools setting for the session |

A request about the server declaration or the agent's tool list concerns the setup job. A request about which vault a session uses concerns the handler.